"Can we have an automated participant sit in on sales calls and capture what is said?" a sales operations manager asks her developer. He uses Claude with the partner-built Zoom plugin from Anthropic's knowledge-work-plugins repository and needs to know which of its skills apply.

The plugin's `zoom-general` skill lists this scenario as Meeting Bots: bots that join Zoom meetings for AI, transcription or recording. It calls for two skills, `meeting-sdk/linux` and `zoom-rest-api`. A third skill, `zoom-webhooks`, is optional; webhooks are event notifications that arrive as HTTP POST requests at an endpoint he runs.

The Meeting SDK skill named for this use case is the Linux one, which he notes in his plan. For detail he opens the linked file, `use-cases/meeting-bots.md`. The plugin also offers the `/build-zoom-bot` slash workflow for building bots, recorders and real-time meeting processors.